**Zoom webhook events and how to simulate one**

Each Zoom webhook request names its event in an `event` field and carries the details in `payload`. The Express.js webhook server example in the partner-built Zoom plugin (rest-api skill, anthropics/knowledge-work-plugins) lists twelve common event types, which fall into three families.

Seven concern meetings. `meeting.created`, `meeting.updated` and `meeting.deleted` report that a meeting was created, had its details changed, or was deleted. `meeting.started` and `meeting.ended` mark its beginning and end. `meeting.participant_joined` and `meeting.participant_left` report a participant joining or leaving.

Two concern recordings. `recording.completed` means a cloud recording is ready, and `recording.transcript_completed` means a transcript is ready. The last three, `user.created`, `user.updated` and `user.deleted`, report changes to users.

A developer can send a simulated event from the shell. The server verifies an HMAC-SHA256 signature made with the webhook secret, so the example's test signs a message built from a timestamp and a JSON body:

```bash
TIMESTAMP=$(date +%s)
MESSAGE="v0:${TIMESTAMP}:{\"event\":\"meeting.started\",\"payload\":{\"object\":{\"id\":\"123\",\"topic\":\"Test\"}}}"
SIGNATURE="v0=$(echo -n "$MESSAGE" | openssl dgst -sha256 -hmac "YOUR_SECRET" -binary | xxd -p)"

WEBHOOK_BASE_URL="http://YOUR_DEV_HOST:3000"

curl -X POST "$WEBHOOK_BASE_URL/webhook" \
  -H "Content-Type: application/json" \
  -H "x-zm-signature: $SIGNATURE" \
  -H "x-zm-request-timestamp: $TIMESTAMP" \
  -d '{"event":"meeting.started","payload":{"object":{"id":"123","topic":"Test Meeting"}}}'
```

As published, the signed message uses the topic `Test` while the posted body uses `Test Meeting`. The server rebuilds its message from `JSON.stringify(req.body)`, so the two bodies need to be made identical for the signatures to match.